**Q: Building an inventory bot that makes several lookups in a row. Do I have to choose between tools and reasoning with Claude?**

You can have both. Adaptive thinking (`thinking={"type": "adaptive"}` in the Python SDK) works with one tool call or several in the Messages API. The agent reasons between calls and keeps its reasoning from turn to turn, as long as you pass the thinking blocks back correctly.

Thinking blocks hold Claude's reasoning in a response, and they are required when you return tool results. Append the whole response content unchanged, empty blocks included. Here `response` is the result of `client.messages.create` and `messages` is your conversation list:

```python
messages.append({"role": "assistant", "content": response.content})
```

One conflict to plan for is that a forced tool call or a prefill skips thinking or returns an error.